**Q: My project folder has symlinks to a shared dataset. I assumed the export follows them and zips up the real files. Does it?**

No. An export from Claude Desktop on third-party (3P) doesn't move symbolic links in a project's folder, so you have to bring over the files they point to yourself. If the export's last screen lists other items and one of your project folders contains symbolic links, this is the thing to check.

Find the files that each link points to on the old device and copy them onto the new device. Hidden files in a project's folder don't move with an export either.